**Is inviting outside people to Claude artifacts by email enabled out of the box?**

That depends on the plan. The setting, Email invitations outside your organization, is on by default on Claude Team plans and off by default on Enterprise plans. An Owner finds it in Organization settings > Artifacts.

Some organizations can't invite outside people at all. That group includes organizations with HIPAA-ready configurations, CMEK (customer-managed encryption keys), education or K-12 terms, zero data retention with redaction, or a hybrid deployment. If your organization has one of these arrangements, email invitations to people outside it aren't available.